**Running a deployment through Google Cloud**

Kwame does research computing for a climate lab whose Claude access runs through Google Cloud (Anthropic managed). He signs in with `gcloud` every day and wants to start an agent deployment at once, but he cannot work out where his project and workspace fit in the address.

For the beta Run Deployment Now endpoint on Google Cloud (Anthropic managed), both go in the URL path. The host is `claude.googleapis.com`, the location is `global`, and the usual `/v1/deployments/{deployment_id}/run` path follows `/invoke`:

```bash
curl https://claude.googleapis.com/v1/projects/$ANTHROPIC_GOOGLE_CLOUD_PROJECT/locations/global/workspaces/$ANTHROPIC_GOOGLE_CLOUD_WORKSPACE_ID/invoke/v1/deployments/$DEPLOYMENT_ID/run \
    -X POST \
    -H 'Content-Length: 0' \
    -H 'anthropic-version: 2026-10-21' \
    -H 'anthropic-beta: managed-agents-2026-04-01' \
    -H "Authorization: Bearer $(gcloud auth application-default print-access-token)"
```

The bearer token comes from `gcloud auth application-default print-access-token`. The POST has no body, which `Content-Length: 0` declares. Kwame sets the project, workspace and deployment variables before running the command.